Landlords of residential properties in Spain are the people for whom ARAG Home Rental insurance was designed. That product is the one available at launch through a connector in the Claude marketplace, whose listing treats further ARAG products as a possibility for future phases ("may be added"). The connector in question is ARAG Spain Insurance Products, known as the ARAG Spain connector.